**Per-project rows don't sum to the total**

*I'm reconciling a project report from the Usage and Cost Analytics API and the sum is off. How do I track it down?*

For reports by project or project tag (beta, header `analytics-usage-cost-2026-08-24`), get the total by sending the same request without its group-by values. A gap in the last few decimal places is rounding. For anything bigger, work through these in order:

1. Confirm that your sum includes rows with no project or no tag value.
2. Compare `data_refreshed_at` in the two responses. If the timestamps differ, a refresh happened in between, so resend both requests.
3. If they match, confirm that you read every page.
4. If you did, resend both anyway, since results can change between pages.